**Libraries ready before the agent starts**

An analytics dashboard product uses an agent to study sales data. Its prompt currently opens with instructions to install pandas and several other libraries, which the developer considers a clumsy workaround.

Claude Managed Agents (beta) lets the cloud environment, the configuration for the agent's sandbox, take care of it. The `packages` field inside `config` installs the listed packages before the agent uses the sandbox. In Python:

```python
environment = client.beta.environments.create(
    name="data-analysis",
    config={
        "type": "cloud",
        "packages": {
            "pip": ["pandas", "numpy", "scikit-learn"],
            "npm": ["express"],
        },
        "networking": {"type": "limited", "allow_package_managers": True},
    },
)
```

The package managers run alphabetically: apt, cargo, gem, go, npm, pip. Here npm installs `express` before pip runs, although `pip` is listed first. Because networking is `limited`, `allow_package_managers` must be `True`.